What was discussed and actioned since the last meeting, taken from a CRM such as Wealthbox, Redtail or Salesforce, forms the opening of a household's meeting-ready estate and tax brief. The estate plan is pulled in as well. This document is the output of estate-and-tax-brief, a skill in the Claude Cowork plugin Claude for Financial Advisors, which is for financial professional use only and is not investment, legal, or tax advice.